**Two unhandled requests in a trail-mapping program**

An agent traces hiking trails in a desktop mapping program, and two of Claude's calls fall through the developer's handler. One arrives with no arguments. The other carries four numbers.

Both are member tools of the `computer_toolset_20260801` computer use toolset. The first is `cursor_position`, whose `input` is `{}`. It wants a brief text reply giving the pointer's location in screenshot pixels, such as `X=512, Y=384`.

The second is `zoom`, which asks to inspect an area at full resolution, useful for tiny elevation labels. Its input looks like this:

```json
{ "region": [100, 200, 400, 350] }
```

The numbers are the top-left and bottom-right corners. Capture only that area and return it as an image. Afterwards Claude still gives coordinates in the full screenshot's space, never relative to the zoomed picture.